**Why a public github.com repo can't back an organization marketplace**

A public repository on github.com cannot serve as the plugin marketplace for a Claude Team or Enterprise organization. Only private or internal visibility is accepted there. A repo on the organization's own GitHub Enterprise host can be connected as well. With an eligible repository in place, plugins are managed as code, and pushed changes reach the marketplace through either an automatic or a manual sync. This setup is known as a GitHub-synced marketplace.